**`service_account_id` path parameter**

`service_account_id` is the string path parameter of Get Service Account, the beta Claude API endpoint `GET /v1/organizations/service_accounts/{service_account_id}`. It holds the ID of the service account to retrieve, a service account being a named non-human identity within the organization. These IDs begin with the prefix `svac_`, as in `svac_01SDCCSbTxrXDpWc1phhtcfK`. With that example ID filled in, the request path reads:

```
GET /v1/organizations/service_accounts/svac_01SDCCSbTxrXDpWc1phhtcfK
```